Better results from an AI come through collaborating with it back and forth, according to the Claude Academy course "AI Fluency for small businesses". An owner looking to raise the quality of outputs in this way relies on two of the four competencies in the 4D Framework that underlies AI Fluency. Those two, Description and Discernment, give the pattern its name: the Description-Discernment loop.